**Reaching Claude on Vertex through US multi-region or global endpoints from Go**

To send Vertex requests to the US multi-region endpoint from Go, a project needs at least release 1.30.0 of `anthropic-sdk-go`, which added that endpoint on 2026-04-03. The global region endpoint has been usable for longer, since the Anthropic Go SDK's Vertex support picked it up on 2025-07-03 with release 1.5.0.